When an attestation on the Security posture page in claude.ai will not save because of its comment, handing the task to an **Owner** does not get around the problem. The page can reject the save for an Owner as well, since role plays no part in that decision. This behavior is called a refused save, and its cause lies in the comment, not in the member's permissions.